Choosing the name or content type that accompanies an upload takes one extra step in the Anthropic Ruby SDK. Before calling `anthropic.files.upload`, wrap the contents in an object that also carries `filename` and `content_type`, so that either value or both are set by the application. The class for this is `Anthropic::FilePart`. Replace the `"..."` placeholder with the real content type.

```ruby
anthropic = Anthropic::Client.new
file = Anthropic::FilePart.new(
  File.read("/path/to/file"),
  filename: "/path/to/file",
  content_type: "..."
)
anthropic.files.upload(file: file)
```